While filling in an architecture diagram for a freight quoting service, an engineer wants to label what Claude Platform keeps after each request. The service has Claude return quotes in a fixed JSON shape and call a rate tool with `strict: true`.

The feature in use is structured outputs, and its eligibility for zero data retention (ZDR) is qualified. Prompts are not stored, and neither are Claude's outputs. The JSON schema alone is cached, for up to 24 hours since it was last used. For the diagram, that means the shipment details in a prompt are not stored, while the schema describing the quote's fields is cached for that window.

Strict tool use falls under the same terms because it uses the same grammar pipeline. Restrictions apply to Covered Models.